**Staying under the 32 MB request limit during repeated zooms**

The Claude API caps a request at 32 MB. In a loop where Claude zooms several times, earlier tool results accumulate in the conversation and count toward that cap. Crops of detailed charts magnified to the full image budget are large as PNG files, and just a few of them can cross the limit. For this reason the zoom tool in the Claude Cookbook's Python recipe sends crops back as JPEG, with media type `image/jpeg`. Conversations that gather many large images can also use the Files API, which keeps request payloads small regardless of history length.